An update request for a Claude Tag Bundle credential can change its name, hosts, or paths as well as its secret. Include only the fields that should change, because any field left out keeps its stored value. A list that you do send replaces the stored list. Certain updates, adding a host for example, must carry the secret as well. The request is part of the Claude Tag API, which is in beta and available to Claude Enterprise organizations only.